**Nested image blocks typed as YAML in the shell**

For a quick vision test against Claude Opus 5.6, the `ant` CLI accepts the whole request as YAML in a heredoc. A hosted picture needs `type: url` plus a `url` under `source`. A file on disk goes in as base64:

```bash
ant messages create <<'YAML'
model: claude-opus-5-6
max_tokens: 1024
messages:
  - role: user
    content:
      - type: image
        source:
          type: base64
          media_type: image/jpeg
          data: "@./vision-example.jpg"
      - type: text
        text: What is in the above image?
YAML
```

The binary file is encoded automatically, and the character that triggers it is the `@` prefix on the path.